Publishing a post from a Claude chat is possible on five named destinations: Google Business Profile, Pinterest, LinkedIn, Instagram and Facebook Pages. A request might read "Post this update to our LinkedIn company page." Alongside them, YouTube, Google Ads and Google Analytics are covered for social media and advertising work. The Claude marketplace connector that provides this is Zapier.